**Which Enterprise Frontier Safeguards guide fits your situation?**

Enterprise Frontier Safeguards (EFS) is in beta and is available under your agreement with Anthropic. The right starting point depends on who uses Claude, where the traffic runs, and how far along you are.

*You don't serve Claude to customers.* Follow "Set up Enterprise Frontier Safeguards on Claude Platform."

*Your customers' traffic runs on another platform.* Begin with "EFS availability."

*You serve Claude to your own customers and are preparing your organization.* Use "Set up your organization." That setup is a one-time job with three parts: terms, a bucket, and workspaces.

*You offer EFS to customers and want it for your staff as well.* Create or link an internal organization, meaning the separate organization for your employees' use of Claude. It can get EFS under the same EFS terms. The person who links it must be an admin of the organization that carries customer traffic and of every organization linked to it, and the link can't be undone.

*You have just set up EFS in the internal organization and want to confirm it.* Open the EFS setup guide and follow "Check your setup," which is the verification step for an internal organization.

*Something went wrong.* The EFS troubleshooting guide for platforms deals with three kinds of problem. It covers error codes, controls that are missing, and changes that get refused.